**The `match` object in a Claude Tag Bundle Domain response**

`match` describes the requests that a Bundle Domain, a network rule of a Claude Tag Bundle, covers. In the response of the beta Claude API endpoint Create Bundle Domain, it holds `condition`, `hosts`, `methods`, `path_patterns` and `ports`. Anthropic's example response for an allow of `example.com` includes these values:

```json
"condition": null,
"hosts": ["example.com"],
"methods": ["GET", "HEAD", "OPTIONS"],
"ports": [443]
```

`condition` is a CEL expression that the requests also fit. It is null when there is none, and this API cannot set it.